Claude Mythos 5 was described by Anthropic on August 21, 2026 as "coming soon to partners' cyber defense tools." On that date the partner availability was still a plan, while the model was already usable in Claude Security in public beta for Claude Enterprise security teams. The reason Anthropic gave for the partner route was "so teams can work where they already do."